Owen owns a small fabrication shop. A quote request arrives for a frame whose drawn dimensions exceed anything his plant can handle, and several other details are missing. Should someone still write to the customer about those details?

The customer-inquiry-intake skill in the Claude for Manufacturing plugin stops first. A hard disqualifier, meaning the wrong process entirely, a part outside the size envelope, or a certification the plant does not hold, produces a no-bid recommendation with its specific reason before any questions go out. As the skill puts it, there is no point asking a customer five questions about a part the plant physically cannot make.

The stop has a limit. It halts the automated sequence, not the inquiry. The inquiry stays open, and Owen's estimator can override the recommendation and proceed.